Shorter advisor answers mean less waiting and a smaller output token bill, which suits workloads where full-length advisor responses are unnecessary. On June 2, 2026, the Claude API's advisor tool gained a way to enforce that brevity by limiting what the advisor model could output. The limit applied per call and was set on the advisor tool definition, written as `tools[].max_tokens`.